**Q: I review analyst drafts, and I'd like to know what citation checks the earnings-analysis skill applies. Beyond sourcing each chart and table, what does it want?**

The `earnings-analysis` skill in Anthropic's `anthropics/financial-services` repository requires a "Sources" section at the end of the earnings update, listing all materials with URLs. Its verification checklist adds several more items. Beat/miss analysis, the comparison of results with estimates, must cite the consensus source with a date. Guidance changes must cite both the current and the prior guidance sources. Key statistics need footnotes. All URLs must be clickable hyperlinks and not plain text, and all SEC filings must be hyperlinked to the EDGAR viewer.